**Q: I assumed the ip-legal fto-triage skill would drop borderline patents to keep the list short for counsel. Is that how it's set up?**

It's the opposite. The fto-triage skill in Anthropic's claude-for-legal repository, which does freedom-to-operate triage, tells Claude always to err toward over-flagging patents. It calls under-flagging a blocking patent a "one-way door," because the consequences can't be walked back: a product launched, a deposition a year later, treble damages on the table. Over-flagging is a "two-way door," because the attorney can narrow the list in a read-through. The instruction to Claude is: "Stay on the two-way door side. Always." When a point is uncertain, Claude is told to flag it and leave the decision to patent counsel.